Wen maintains one dotfiles repository for all her machines and is tired of adding a separate opt-out line for each command-line tool that reports usage. She wants Claude Code to follow a single shared switch.

Claude Code honors `DO_NOT_TRACK`, the cross-tool convention recognized by many developer CLIs. Setting it to `1` opts out of telemetry with the same effect as Claude Code's own `DISABLE_TELEMETRY`, and that includes turning off feature-flag fetching. She adds this to `~/.bashrc`:

```bash
export DO_NOT_TRACK=1
```

The two variables differ in how their values are read. Claude Code reads `DO_NOT_TRACK` as a standard boolean, so `DO_NOT_TRACK=0` leaves telemetry on. `DISABLE_TELEMETRY` opts out on any non-empty value, even `0` or `false`.